**Q: Can I switch sandboxing on or off with a flag on `claude remote-control`? I figured at least `--no-sandbox` would go through.**

No, neither direction works on that command. Claude Code's `claude remote-control` supports neither `--sandbox` nor `--no-sandbox`. Whichever one you pass, Claude Code names it in a command-line error:

```
--sandbox is not supported by claude remote-control
--no-sandbox is not supported by claude remote-control
```

You get the first line for `--sandbox` and the second for `--no-sandbox`. Swapping one flag for the other only changes which message appears. If a script or shell alias builds your `claude remote-control` command, look there for either flag and leave it off.